**The `auto` policy and relayed text**

The `auto` permission policy in Claude Managed Agents (beta) can treat outside text as your instruction when that text arrives in a `user.message` event. A typical case is a message that your application relays from someone else. When relaying, say where the text came from. Doing so lowers the risk without removing it, and `auto` can still read the relayed words as coming from you.